"Percent of staff who haven't customized Claude" is the headline figure proposed for a courier company's tooling scorecard. The plan is to count empty values and absent people. Claude's Compliance API cannot support that number. Its user preferences endpoint, `GET /v1/compliance/organizations/{org_uuid}/user_preferences` (beta, Claude Enterprise only), withholds some members' instructions after certain domain claims or personal-data moves, and the response does not mark them. A withheld member and a member who saved nothing both disappear from the default list, and both show `null` for `conversation_preferences` and `cowork_global_instructions` under `include_unset=true`. A missing member or a `null` value is not proof that someone has no instructions. The scorecard can instead count members with a returned value and label the rest "none returned".